Lena's export script at a marketing agency gets a `422` on two different Artifacts, and she has been handling both by resending the same request.

The Compliance API's Download Code Artifact Content endpoint distinguishes them by error code. `multi_file_unavailable` means the Artifact is a Claude Doc or Claude Sheet and the request did not set `multi_file_format=zip`, or that the latest version cannot be returned as a single file. She should add the parameter when the error's message says to:

```bash
curl "https://api.anthropic.com/v1/compliance/apps/code/artifacts/$ARTIFACT_ID/content?multi_file_format=zip" \
    -H 'anthropic-version: 2026-10-21' \
    -H "Authorization: Bearer $ANTHROPIC_COMPLIANCE_API_KEY"
```

`file_set_unavailable` appears when the request already sets `multi_file_format=zip`, the Artifact is neither a Claude Doc nor a Claude Sheet, and one of the latest version's files has a path the API cannot export. That error should not be retried.